The **Rotate token** click in the Claude Console has an immediate effect on a manually provisioned MCP tunnel for Claude Platform (research preview): the current token is invalid from that moment. Until a Docker Compose host has the new `TUNNEL_TOKEN` and a restarted cloudflared container, any cloudflared restart there, whether from a crash or a host reboot, leaves that host unable to reconnect. Update the variable on every host promptly, and from `mcp-tunnel/` on each one run:

```bash
docker compose up -d cloudflared
```